**Q: If my shelf bracket passes the stress test in Claude 3D Builds, I can skip testing it physically, correct?**

That is mistaken. The stress test in Claude 3D Builds, announced in beta on Dec 21, 2026, gives what Anthropic calls "an early estimate of where a part might bend or break." Anthropic attaches a direct warning: "It's an estimate, so test anything that holds weight or affects safety in real life too." A shelf bracket holds weight, so it falls under that warning and needs a real-world test. The stress test belongs to the feature's "Try it" step, which also lets you watch how your design behaves in a simulation.